**Q: At a 64k output cap, Claude Fable 5.2 got 77.4% and Claude Opus 5.5 got 75.6%. Does that rank the two models?**

It's weak evidence for a ranking. The two models were scored by different versions of the benchmark's grading code, and their 64,000- and 128,000-token figures are each a single run.

Both results come from Anthropic's internal output-cap benchmark: about 130 repository tasks, a plain API agent loop, one attempt per task, with safety refusals counted as failures. In the Claude Opus 5.5 and Claude Fable 5.2 runs, a turn that reached the cap ended its attempt. Effort differed as well, with Opus 5.5 at its default, `medium`, and Fable 5.2 at `high`, its default on the Messages API.